**Babysitting compared with orchestrating: how one Code with Claude session is framed**

The claude.com page for the Code with Claude session "Stop babysitting your agents" sets two ways of working with an AI against each other. Its opening line is "Stop babysitting your AI and start orchestrating it."

| | Babysitting | Orchestrating |
|---|---|---|
| What the page tells the reader to do | Stop | Start |
| Wording in the description | "Stop babysitting your AI" | "start orchestrating it" |
| Place in the session's framing | The practice to move away from | The practice to move toward |
| Present in the session's name | Yes | No |

Babysitting is the term that gives the session its name, while orchestrating appears in the description as its replacement. Both verbs apply to the same object, which the opening line calls "your AI."

The second sentence of the description says what the session contains. It is presented as "A walkthrough of the workflows Claude Code engineers use to get the most out of the agent." Three things follow from that sentence: the session takes the form of a walkthrough, its material is the workflows used by Claude Code engineers, and the stated aim of those workflows is getting the most out of the agent.